**A conversation about one beta flag and several clouds**

Two engineers are preparing an agent that uses extended thinking, the deprecated Claude mode with a fixed `budget_tokens` budget, for more than one cloud.

**Ines:** First, is extended thinking available everywhere we deploy?

**Tomas:** Yes. It's on the Claude API, Amazon Bedrock including `bedrock-runtime`, Claude Platform on AWS, both the Anthropic managed and Google managed versions of Claude Models on Google Cloud, and Microsoft Foundry.

**Ines:** We send `interleaved-thinking-2025-05-14` so the model thinks between tool calls. Must we strip it for models that don't use it?

**Tomas:** Not on five platforms. The Claude API, Amazon Bedrock (`bedrock-mantle`), Claude Platform on AWS and the two Google Cloud offerings accept that beta on any model. Where it has no effect, they ignore it.

**Ines:** And `bedrock-runtime`?

**Tomas:** There it goes in the request body, in the `anthropic_beta` array. That part of the JSON looks like this:

```json
{
  "anthropic_beta": ["interleaved-thinking-2025-05-14"]
}
```

**Ines:** If a platform ignores the beta, a successful response tells us nothing about interleaving.

**Tomas:** Correct, so we check by model. On Claude Opus 4.6 the beta does nothing, and only adaptive thinking interleaves. An Opus 4.6 request with thinking type `"enabled"` and the beta won't think between tool calls.

**Ines:** What about models that reject `"enabled"` altogether?

**Tomas:** The beta has no effect on them either. They interleave through adaptive thinking, with no beta needed. For those models and for Opus 4.6, the change to make is the thinking type.